**Replacing a hand-written page trimmer**

To keep input small, the developer of a genealogy research tool downloads parish-record pages on her own server, cuts them short, and pastes the remainder into the prompt. Claude's web fetch tool can retrieve the pages and trim them itself. Its `max_content_tokens` parameter caps how much fetched content enters the context and truncates whatever exceeds the cap, which keeps token usage in check on large documents.

```python
client = anthropic.Anthropic()

response = client.messages.create(
    model="claude-opus-5-6",
    max_tokens=4096,
    messages=[{"role": "user", "content": "List the surnames at https://example.com/parish-records"}],
    tools=[{"type": "web_fetch_20250910", "name": "web_fetch", "max_content_tokens": 100000}],
)
```

This Python SDK call has two caveats. The cap is approximate, so actual input tokens can differ by a small amount. It also covers text only, so records published as PDFs, which are binary content, are not limited by it.